Paying the lower rate on most tokens while still using a frontier model is possible on Claude Platform when two models share the job. If one frontier model does everything, every token is billed at that model's price. If a lower-cost Claude model takes on the larger part of the token volume, most of the usage is billed at the cheaper rate instead. That cost effect is the reason to combine Claude models, and the approach that produces it is known as a multimodel strategy.